Fearing half-written turns, the developer of a pub-quiz host bot discards the server-side conversation after any error and logs an estimated token cost for each failed call. Both habits are unnecessary for the five coded errors of message threads, the Claude Messages API beta (header `message-threads-2026-08-12` on every request) that lets later requests send only new messages.

The errors are `thread_not_found` (404) and four 400s: `thread_fingerprint_mismatch`, `thread_already_continued`, `thread_continue_in_flight` and `thread_unsupported_request`. All of them come back before the model runs. No tokens are used, and the thread is unchanged.

The bot can therefore record zero tokens and apply the remedy that matches the code. After a fingerprint mismatch, for example, it keeps the thread's fixed fields the same. A `thread_not_found` still calls for replaying the full conversation in a new create request.